**`destination`, `visibility` and `recipient_count` on `meeting_notes_distributed`**

Three fields of the `meeting_notes_distributed` activity, returned by the Claude API's `GET /v1/compliance/activities`, describe how the Claude Meetings assistant's notes were delivered. `destination` says where the notes were sent and is either `email` or `unspecified`. `visibility` says who they were addressed to and is `owner_only`, `recipients` or `unspecified`. `recipient_count` is a number giving how many people the notes were sent to; it is optional and can be null.

```json
{
  "type": "meeting_notes_distributed",
  "destination": "email",
  "visibility": "recipients",
  "recipient_count": 3
}
```